**Quick code review, please. I wrote `{ type: "user.message", content: "Review the auth module" }` for a Claude Managed Agents session. Correct?**

The `type` is right, but `content` has the wrong shape. On a `user.message` event, `content` is an array of content blocks, and a text block is an object with `type: "text"` and a `text` string. Here is the corrected call in the TypeScript SDK, given an existing `session`:

```typescript
await client.beta.sessions.events.send(session.id, {
  events: [
    {
      type: "user.message",
      content: [{ type: "text", text: "Review the auth module" }],
    },
  ],
});
```

Two arrays are involved: `events` holds the event, and `content` holds its blocks. If you plan to read the reply from the event stream, open that stream before this call, because it delivers only events that occur after it opens.